**Q: My UI lists running tasks, and sometimes a user clicks stop on one that already ended. Will `stop_task` fail in that case with the TypeScript Agent SDK?**

On version 0.3.163 and later it succeeds. That release of the Claude Agent SDK for TypeScript changed `stop_task` control requests to return success when the target task is already gone. The two states covered are `not_found` and `not_running`.

The change was made so that SDK clients can reliably prune stale task chips, the leftover UI entries for tasks that are no longer active. Send `stop_task`, and remove the entry when the request succeeds. Keep in mind that success doesn't prove the task was running at that moment, since a task that had already gone produces success too.